**Incident review: attribution lost through the wrong SDK client**

*An illustrative review for teams using Claude in Amazon Bedrock (`bedrock-mantle`) with the Python SDK.*

**What happened.** A team created user profiles, which tie Claude requests to end customers, in its Claude API organization. It then reused the SDK client for the Claude API to send traffic to Amazon Bedrock. The requests weren't attributed to anyone.

**Cause.** The Claude API client places the ID in the `anthropic-user-profile-id` header. Amazon Bedrock doesn't read that header, so a request with the ID only there counts as unattributed. Bedrock expects a top-level `user_profile_id` field in the request body.

**Why it went unnoticed.** The team assumed that a misplaced ID would produce a failure. An error can't be relied on to expose this mistake.

**Contributing factor.** Engineers blurred two roles. On Amazon Bedrock, as on Claude Models on Google Cloud (Google managed) and Microsoft Foundry, the Anthropic organization's credentials exist only to manage profiles. Calls to Claude still use the cloud platform's credentials.

**Fix.** The service switched to the latest SDK client for `bedrock-mantle`, which writes the ID into the body:

```python
from anthropic import AnthropicBedrockMantle

client = AnthropicBedrockMantle(aws_region="us-east-1")

message = client.messages.create(
    model="anthropic.claude-opus-5-5",
    max_tokens=1024,
    messages=[{"role": "user", "content": "Hello, Claude"}],
    user_profile_id="uprof_011CZkZCu8hGbp5mYRQgUmz9",
)

print(message)
```

The `AnthropicBedrockMantle` class is imported from `anthropic`, and `user_profile_id` is passed to `client.messages.create` next to `model`, `max_tokens` and `messages`.

**Follow-up.** Reviewers now reject Bedrock code that uses the Claude API client for attributed requests.